In a school district's IT channel on Slack, a technician asked Claude when the laptop refresh begins. Claude answered with the wrong week. The technician knew the right date, shrugged, and was about to open a new thread and rephrase the question from scratch.

With Claude Tag, which is Claude working in Slack, the fix for a wrong answer is to stay in the same thread, say that the answer is wrong, and supply the correct one:

```
@Claude that's wrong: the refresh starts the second week of June, not the first. Redo the timeline with that date.
```

Correcting it in place is also how a person steers Claude's next attempt. Claude can be wrong even when it sounds certain, so the technician should check the source links on the revised answer before sharing it.